**Trend analysis in a Claude feedback workbook**

Trend analysis, included in a feedback workbook that the Claude app creates from user comments, reveals the velocity and direction of each issue. Claude tracks two things there: the absolute numbers and the rate of change. A complaint with 5 mentions three months ago and 40 mentions last month therefore stands apart from one whose count has held steady, because the two tell different stories.